# Decision guide: which repair brings back the wait tool?

This guide is for Claude Messages API requests with async tools that fail because the wait tool is missing while `messages` contain a running result (`status: "running"`) or a late result (a further `tool_result` for the same call). Start from how the tool went missing.

**`tools` has no entry for it.** The 400 error reads `a request with a running or late result needs an entry for the wait tool`. Add the wait tool to `tools`. On a message thread this takes a new create request that replays the conversation, because continue requests can't carry `tools`.

**A `tool_removal` block withdrew it.** The 400 error reads `must leave the wait tool available after its last message`. End `messages` with this message, following the last `user` message:

```json
{"role": "system", "content": [{"type": "tool_addition", "tool": {"type": "tool_reference", "name": "wait"}}]}
```

On a thread, include the block in the continue request that delivers the result. Without a thread, resend the message with every later request.

**A `tool_addition` block defined a custom tool named `wait`.** The error is the same as in the previous case, but the custom tool has taken the wait tool's place, and referencing `wait` won't undo that. Rename the custom tool in each defining block and in its past calls, or delete the block if Claude never called the tool. Then add the wait tool back if a `tool_removal` block withdrew it too.

The third repair changes a `system` message. If that message has been sent, the prompt cache is invalidated from that point, later thinking blocks may fail the prefix check, and a threaded conversation must be replayed through a new create request.